**Reading connection errors in Claude Code**

Most network and connection errors in Claude Code describe one of two events: a request never reached its destination, or something between Claude Code and the API changed the response on its way back. The origin is usually the local network, a proxy, a firewall, or the network policy of a cloud environment.

When the TCP connection to the API fails or never completes, Claude Code describes the common failures in words and keeps the error code in parentheses:

```text
Unable to connect to API. Check your internet connection
Connection refused — a firewall or proxy may be blocking it (ConnectionRefused)
Can't reach the API server — check your internet or DNS (ENOTFOUND)
No internet route — check your connection or VPN (EHOSTUNREACH)
Couldn't connect through your proxy (ERR_PROXY_TUNNEL) — the proxy refused the tunnel: check its credentials and that it allows this host
Connection dropped (ECONNRESET)
Request timed out. Check your internet connection and proxy settings
```

A message and a code are not always paired one to one. `Connection refused` can carry `ConnectionRefused` or `ECONNREFUSED`, and `Can't reach the API server` can carry `ENOTFOUND` or `FailedToOpenSocket`. A code that Claude Code doesn't recognize falls back to `Unable to connect to API` with the code in parentheses. Before v2.1.227, all of the coded messages took that form, as in `Unable to connect to API (ECONNREFUSED)`.

Three causes are common across the group: the machine has no internet access, a VPN blocks `api.anthropic.com`, or a required corporate proxy hasn't been configured. A firewall also has to allow the hosts in Claude Code's network access requirements. Intermittent failures are retried automatically.